**Settings in "Multi-agent teams under latency pressure and budgets"**

`COOKBOOK_MODEL`, `COOKBOOK_EFFORT` and `COOKBOOK_USER_ID` are the environment variables that configure this Python Claude Cookbook recipe. The first picks the model for every agent (default `claude-fable-5-1`). The second sets effort to `low`, `medium`, `high`, `xhigh` or `max` (default `xhigh`). The third is optional and is sent as `metadata.user_id` if set. The constant `PROGRESS_EVERY` gives the seconds between printed progress lines, and `None` prints none.

```python
MODEL = os.environ.get("COOKBOOK_MODEL", "claude-fable-5-1")
EFFORT = os.environ.get("COOKBOOK_EFFORT", "xhigh")
USER_ID = os.environ.get("COOKBOOK_USER_ID")
PROGRESS_EVERY = 30
```